**Data and privacy page in claude.ai**

The Data and privacy page, found under **Organization settings** in claude.ai, is where an organization sets its retention policy. That policy governs the claude.ai chat, file, and project content that is accessible through Anthropic's Compliance API. The content follows the policy with one exception: a user can delete it sooner, in which case it does not last for the full period.